Don't query your accounts the moment a browser returns from Claude's approval page to your connector's authorization server. First use your own `state` value, not Claude's, to locate the request from Claude that you saved earlier, and verify `iss` on the callback. Next come the code exchange and ID token validation. Only then do you look for the person's account. These tasks open the "Sign the person in" step of sign-up with Claude, which is a Beta Service.